**Q: If our admin disables Artifacts, does every link I've ever shared from Claude die? I have some older legacy artifacts and a few Cowork files out there.**

Some survive. When a Claude Team or Enterprise organization turns the Artifacts setting off, legacy artifacts and live artifacts continue to work. Links you already shared to them still open, and so do links already shared to chat files or Cowork files.

The exception is republishing. If you took one of those items, republished it as an artifact and shared that link, the link stops working while Artifacts is off. Links to the organization's other artifacts, including public links and email-invitation links, also stop until Artifacts is turned back on.